# Questions learners ask before starting the MCP chatbot project

**What does the project build?**
In the Claude Academy course "Claude with Google Cloud's Vertex AI", you build a CLI-based chatbot in Python, meaning one that you use from a terminal. It lets a user work with a set of documents by writing in natural language. The build demonstrates how clients and servers of the Model Context Protocol (MCP) operate together.

**Which download do I start from?**
Start from `cli_project.zip`. It is the starter project that you keep building on, and you extract it into whichever development directory you like.

**What is `cli_project_COMPLETE.zip` for?**
That archive is the completed chatbot. Use it to check your own work against the finished version.

**Where are the detailed setup instructions?**
They are in the `README.md` file that comes inside the project.

**Do I have to use UV?**
No. UV and pip are the two supported ways to install the project's dependencies. UV is recommended, and pip is the alternative.

**Where does the chatbot keep its documents?**
All of them are stored in memory, which keeps the project simple.

**What kinds of documents are in the collection?**
It includes files like `document.pdf`, `spreadsheet.xlsx`, `report.txt` and `spec.md`.